A process engineer believes a temperature spike caused last week's dimensional drift, but the sensor log and the inspection records come from different systems. Asking "why did this happen?" or "root cause" in Anthropic's Claude for Manufacturing plugin invokes `root-cause-capa` (CAPA stands for corrective and preventive action). The skill puts sensor history, inspection measurements, maintenance records and prior tickets on one timeline, but first it checks that the clocks in those systems agree. If they don't, it refuses to draw a correlation, so his theory about the spike won't be confirmed by misaligned timestamps. Control charts and clustering are computed rather than judged by eye. He gets ranked candidate causes, each with the evidence against it as well as for it, and the cheapest test that would settle which one is right.